**A credit line for the library's helper**

Patrons of a regional library network have asked "Marginalia" for reading suggestions for three years. The developer just rebuilt it and wants the About screen to credit the technology underneath without discarding a name that is printed on bookmarks in every branch.

Marginalia now runs on Claude Managed Agents (beta), and the branding guidelines offer a pattern for partners that have an existing agent name: "{YourAgentName} Powered by Claude". The partner's agent name fills the placeholder, so the About screen reads "Marginalia Powered by Claude".

The ending should stay as written. Extending it to "Claude Code" or "Claude Cowork" would introduce names that partners are not allowed to use. The credit is also a choice: Claude branding is optional, so the library could show "Marginalia" alone. Either way, the app should maintain its own branding and not appear to be an Anthropic product.